**Saying stop versus running low on budget**

Calling a halt to an eval-based Claude API latency search ends billing: the report covers what has been measured so far. Running down to the held-back budget or time works differently, because the closing stages, from picking two results to the final re-run, go ahead. They also go ahead when the target is met or the whole plan of levers, sweep and combinations is complete. On a met target, a user who is present is asked whether to continue, with "stop here" recommended; an unattended search stops searching. These are the search's four endings.